**Decision Guide: Missing Inputs in the Claude for Manufacturing root-cause-capa Skill**

The `root-cause-capa` skill in the Claude for Manufacturing plugin investigates nonconformances and drafts the 8D corrective action report. It runs on exports alone, and scheduled files of sensor and inspection data are the designed path. Find the missing input below to see what the skill instructs Claude to do.

**Is there no historian export?** The skill calls this very common, since most assets are not instrumented. Claude proceeds on inspection, production and maintenance evidence and says that sensor data was unavailable.

**Are inspection measurements missing?** No SPC (statistical process control) drift check runs. Claude reasons from the condition as described.

**Is the ERP (NetSuite or Infor M3) unavailable?** Lot and material-receipt evidence goes with it, so a supplier-caused determination usually cannot be reached. Claude says that instead of reaching the determination on weaker grounds.

**Is the plant's 8D template missing?** Claude uses the standard eight-discipline structure and flags that the controlled template was not available.

**Are the `Artifact` or `ArtifactData` tools unavailable?** The investigation and the 8D are unaffected. The Quality page is offered in the conversation, showing only the current NCR (nonconformance report), with the message "The Quality Register was not updated".

**Is Limble not included, or is no connector to a CMMS (computerized maintenance management system) live?** The skill treats this as minor. Maintenance history arrives in the scheduled export through the `data-consolidate` skill, and the maintenance-correlation check runs on it unchanged. What changes is freshness. A repair logged after the last export will not be on the timeline, so Claude names maintenance explicitly as an export-sourced input in the evidence appendix.